The "Delete this organization" button is the final confirmation when a Console Admin deletes a Claude Console organization. It becomes clickable only after the Admin types "delete [your org name]" as indicated in the modal, with the organization's own name in place of the brackets. Once the phrase is entered, the Admin clicks the button to confirm the deletion.